A study coordinator chose to do background research only, and now the principal investigator says the idea looks worth drafting in full. She hopes that the work already done won't be repeated. When Research Only mode of the clinical-trial-protocol skill in Anthropic's anthropics/healthcare GitHub repository finishes, its completion message reports four key findings: the number of similar trials found, the recommended pathway, the number of FDA guidance documents identified and the recommended study design. It then offers two choices. Option 1 continues with full protocol generation (steps 2-5); it sets `execution_mode = "full_protocol"` and starts from Step 2, since Steps 0 and 1 are complete. Option 2 exits so that she can review the summary saved at `waypoints/research_summary.md`, and she can restart the skill anytime to continue with protocol generation.